An infrastructure-troubleshooting agent resends its full history on each request. Its developer wrote a counter that subtracts used tokens and sends Claude the lower figure every time, and cached prefixes have stopped matching.

The counter is the cause. The figure is `task_budget.remaining`, part of a task budget, the advisory token total for an agentic loop (Messages API beta, header `task-budgets-2026-03-13`, supported models such as Claude Opus 5.6). The server injects its own budget-countdown marker on each request, and that marker does not match across requests. Decrementing `remaining` client-side on each follow-up invalidates any prompt cache prefix that contains it.

To preserve prompt caching, set the budget once on the initial request and let Claude self-regulate against the server-side countdown without mutating the value. For a loop resending full uncompacted history, omit `remaining`, as in this Python value:

```python
output_config = {"task_budget": {"type": "tokens", "total": 100000}}
```